Educational resources and guidance for minors are among the safety measures Anthropic suggests to organizations whose products incorporate its API(s) and are used directly by minors. These materials cover safe and responsible use of the product. They are one of four example measures, listed alongside age verification systems, content moderation and filtering, and monitoring and reporting mechanisms, and the list does not exclude other measures.